**Q: Can I safely read and write back `environment_id` through the Claude Tag API when a channel runs on a pool limited to certain members?**

Yes, if you send the same ID to the level that stores it. A self-hosted runner pool that only some members may use is called a restricted pool. Reading a Slack channel or workspace that's on one returns the pool's `ccpool_` ID like any other. Resending that ID to the channel or workspace that stores it makes no change to the environment.

Putting a level on a pool that every member may use is allowed through the API. However, changing the environment of a level currently on a restricted pool returns `400`. The API is in beta for Claude Enterprise organizations only.